**Can I reproduce a missed match locally? The response shows the pattern Claude sent to the regex tool search tool, and my invoice tool wasn't returned.**

Yes. The Claude API's regex variant, `tool_search_tool_regex_20251119`, uses Python `re.search()` patterns, so you can test in Python. First review the four fields that are searched: the tool's name, its description, its argument names and its argument descriptions. Then try the pattern against that text:

```python
import re; re.search(r"your_pattern", "tool_name", re.IGNORECASE)
```

Replace `"tool_name"` with each field in turn. If none of them match, the pattern doesn't fit the tool's wording, which explains the miss. Don't spend time on upper versus lower case, because matching is case-insensitive and casing differences aren't the problem.